**Q: algorithmic-art skill: what's the same in every artwork, and what changes?**

Three things are constant under the algorithmic-art skill from Anthropic's anthropics/skills repository. Every artwork carries Anthropic branding (colors, fonts, layout), always has seed navigation for moving between variations, and arrives as a self-contained HTML artifact. The branding applies to the UI styling, not to the colors of the art.

Everything else is variable: the algorithm itself, the parameters, the UI controls and the visual outcome. For those choices the skill tells Claude to "trust creativity and let the philosophy guide the implementation". The philosophy is the algorithmic philosophy, a 4-6 paragraph description of the computational approach that Claude writes before the code.